Only staff use the catalog-cleanup tool at an auto-parts distributor. It calls Claude on Amazon Bedrock, and a developer has been assigned to find out how the company gets the no-retention option for it. He has found a procedure written for end customers and wonders whether to follow that.

For zero data retention (ZDR) on Amazon Bedrock for your company's own use, ask your Anthropic account team how to start. That is this distributor's case, since no outside customer is involved.

Two neighboring goals have their own setup procedures: ZDR for your end customers on Amazon Bedrock, and Enterprise Frontier Safeguards (EFS) on Amazon Bedrock. In both, the link between the AWS account and Anthropic is started from AWS. None of these three Bedrock goals uses the self-serve **Link account** steps in Anthropic's Verification Portal, so the developer shouldn't enter the account ID there.